Shutdown code can close out slow tool calls without any network traffic to Claude. The Claude Messages API reads the state of an async tool call (one answered earlier as `running`) only from the conversation, so a closing result stored in `messages` counts from the moment that history is resent. Dropping one job in a live session differs: its closing result rides along in the following request, subject to the server tool rules if the latest response left a server tool or MCP connector call without a result. In both cases the closing result is a `tool_result` with the status `failed`.